Yearbook season worries the developer of a school photo-layout agent. For ten months almost nobody uses the product, and then hundreds of schools submit pages in the same fortnight. His planning notes list three things to build: something to add capacity, something to start and clean up containers, and something to hand jobs out.

With Claude Managed Agents, those three items are covered when the containers run in Anthropic's infrastructure. He creates an environment, which is a reusable configuration template for containers, with `type: "cloud"` in its `config`, and he passes its `environment_id` when creating each session. Anthropic then handles scaling, the container lifecycle and work orchestration.

This applies to containers that Anthropic hosts. The alternative, `config: {type: "self_hosted"}`, runs tool execution in a container that the developer controls in his own infrastructure.